A spend limit in Claude Tag caps how much of the organization's usage balance Claude Tag can use each billing period. The usage balance is the amount an Owner funds, in the organization's billing currency, to pay for Claude's work in Slack channels, threads, and group DMs. An Owner sets the limit. It has no effect on a one-to-one DM from a member who has connected a Claude account, since that DM follows the usage limits of the member's own seat. Claude Tag is offered on Team and Enterprise plans.